**Approved for the Cyber Verification Program, Google Cloud project linked. Where do I switch access on?**

Go to the Cyber Verification Program's page in Anthropic's Verification Portal and look under **Access on linked accounts**. The program has access levels, and once your organization is approved, you turn them on separately for each linked AWS account or Google Cloud project. A linked account is one that you've proved you administer so that Anthropic programs can apply where you use Claude.

Expect two things along the way. The portal can ask for billing details before it lets you proceed. After you make a change, it can take some time to reach the account, so the new access level might not be in effect right away.